**How the Claude Tag API resolves a channel's settings**

The Claude Tag API (beta, Claude Enterprise only) combines three levels of configuration for a Slack channel: the channel itself, its workspace, and the Slack defaults. Slack defaults are the organization-wide values set in claude.ai. Along with the combined result, the API names the level that each value comes from, which lets an admin check that Claude follows the organization's policy in that channel.